**Do all conversations share a pod in the cookbook's Kubernetes deployment? If not, aren't new sessions slow to start?**

I'm curious how the Claude Agent SDK agent in "Hosting your agent" balances isolation against startup time.

**Answer:** Conversations don't share pods. The Kubernetes tier of that Claude Cookbook recipe uses pod-per-session routing, where a request travels from the gateway through Redis to the pod for that session (gateway → Redis → pod). Each conversation therefore has its own blast radius, meaning trouble in one session is confined to that session's pod.

Startup time is handled by a separate mechanism, a standby pool of pre-warmed pods. Because those pods are already warm, a new session doesn't pay cold-start latency. With this tier you operate the cluster, the gateway and Redis yourself.